**If our Claude Code allowlist leaves out the model that auto mode's classifier normally uses, which model handles those requests?**

On Claude Code v2.1.210 or later, when `availableModels` excludes the default classifier model, the auto mode classifier requests that would have gone to it run on the session model. Fable sessions are different: those requests go to an Opus model.

Watch that Opus fallback if you use a provider other than the Anthropic API. There it runs on the model set in `ANTHROPIC_DEFAULT_OPUS_MODEL`, or on Opus 5 when you haven't set that variable, and Claude Code does not consult the allowlist for this choice. A Fable session on such a provider can therefore send classifier requests to an Opus model your list doesn't include.